**The files in a Claude Code mod**

A Claude Code mod is a plugin made of three files: a manifest, a `hooks.json` that points to the code, and the code file. For a JavaScript mod named `hello-tabs`, the manifest is `hello-tabs/.claude-plugin/plugin.json`:

```json
{
  "name": "hello-tabs",
  "version": "0.1.0",
  "description": "Opens a pane with two tabs and a counter",
  "author": { "name": "Your Name" }
}
```

The file `hello-tabs/hooks/hooks.json` names the entry point:

```json
{
  "modules": ["./register.js"]
}
```

The code itself is saved as `hello-tabs/hooks/register.js`.